A developer building a job-posting parser has frozen 25 real requests to test cheaper Claude API configurations. She assumes she must have another model call grade every output.

For a minimal cost eval, the judging method is whichever is cheapest for the workload. Three options come first: golden answers (known correct outputs) to diff against, a short rubric that a person scores each output on, or an automated checker that confirms tests pass, JSON validates, or required fields are present.

Her parser returns JSON with a title, location and salary range, so an automated checker that validates the JSON and looks for those fields suits it. A model-graded judge is acceptable when nothing cheaper exists. It is itself API spend, though, and needs approval like the eval runs it would grade.